**I'm new to being an admin on Claude Team and a bit nervous. A colleague lost her phone, and I want to sign her out of everything, but will she lose her projects or her role?**

She won't. "Sign out everywhere," a beta feature on Claude Team and Enterprise plans, ends her sign-in sessions on every device and revokes her trusted devices, but her membership is left alone. She stays in your organization with the role she had, and her chats and projects aren't deleted. She can sign in again right after.

One side effect is worth mentioning to her first: sessions belong to her account, so she'll also be signed out of any other organization or individual plan she uses.